**Q: Dependabot's workflow runs are restricted by GitHub anyway. Do they stay restricted if PR Steward pushes a fix to a Dependabot pull request?**

Access depends on who triggers the run. When Dependabot triggers it, or someone re-runs that run, GitHub gives it, for most events, a `GITHUB_TOKEN` that's read-only by default, with Dependabot secrets in place of Actions secrets.

When PR Steward's push or one of its labels triggers the run, that run gets the same `GITHUB_TOKEN` permissions and Actions secrets as a run that a teammate triggers. Because of this difference, check your Actions secrets and `GITHUB_TOKEN` permissions before you list Dependabot for PR Steward in `.claude/skills/steward/SKILL.md`.